A CRA escalation event, in the Model Context Protocol (MCP) project, is a problem that gets passed to the Linux Foundation steward under the EU Cyber Resilience Act (CRA): an actively exploited vulnerability or a severe incident. A vulnerability with no evidence of exploitation does not qualify as one. It is still reported through a private advisory on the affected repository.